A reply that contains no thinking still occupies a slot in the window of recent turns whose thinking the Claude API retains. The assistant turn in progress occupies one as well. With a window of 4, the current turn and one thinking-free turn use half of it, leaving two slots for other earlier turns. This is the counting rule for `thinking_turns`, the unit in the `keep` option of `clear_thinking_20251015`, the thinking block clearing strategy in context editing (beta, header `context-management-2025-06-27`).